Mutiny's architecture emphasizes collaboration between humans and the AI agents that generate its branded sales assets. Co-founder and CTO Nikhil Mathew described three properties of the agent's output: "Everything the agent generates is a hundred percent editable in the browser. It can stream in real time, and it's fully multiplayer." By multiplayer he meant that several people and agents can work together in one workspace.